**How to find your way around the "Classification with Claude" cookbook guide**

"Classification with Claude" is a guide in Anthropic's claude-cookbooks GitHub repository, stored in `capabilities/classification/`. It teaches how to use Claude for classification tasks, meaning tasks that sort inputs into categories. Its particular focus is on scenarios with complex business rules and limited training data.

The folder's README lists three items:

```
capabilities/classification/
  guide.ipynb
  data/
  evaluation/
```

1. **Open the tutorial.** The main tutorial notebook is `guide.ipynb`. According to the README of the parent `capabilities/` directory, the guide walks through data preparation, prompt engineering with retrieval-augmented generation (RAG), testing and evaluation. RAG is a way of enhancing Claude's capabilities with domain-specific knowledge that is retrieved for the task.

2. **Locate the data.** Files for the examples and for testing are kept in `data/`. Look there when you want the material that the examples and tests work with.

3. **Find the evaluation scripts.** These are in `evaluation/`, and they use Promptfoo.

4. **Read the evaluation instructions.** The folder's top-level README does not explain how to run the scripts. It points readers to a second README inside the evaluation directory, `evaluation/README.md`. From the root of the repository, the full path is `capabilities/classification/evaluation/README.md`.

A reader who wants only the classification technique needs the notebook and the data. Someone who also wants to evaluate the results needs the Promptfoo scripts and their separate instructions.